**Keeping Claude Science model inference in the United States**

To have Claude Science requests processed by the model inside the United States, an organization needs to be on a usage-based Enterprise plan. The control that does this is called US-only inference, and it treats Claude Science just as it treats the other Claude apps the organization uses. The standalone Claude Science desktop app has closed: access ended December 16, 2026, or January 8, 2027 for Enterprise.